**Q: I'm new to Claude Managed Agents. I want my agent's model requests to run in the US. Where does that setting go, and what values can it take?**

The setting is `inference_geo`, and it goes inside the agent's `model` config, next to `effort` and `speed`. It accepts two values, `"global"` and `"us"`. In Python, with `anthropic>=0.121.0` and the Managed Agents beta header:

```python
import anthropic

client = anthropic.Anthropic()

agent = client.beta.agents.create(
    name="us_records_analyst",
    model={"id": "claude-sonnet-5-5", "inference_geo": "us"},
    system="You answer questions about the records you are given, concisely.",
    tools=[{"type": "agent_toolset_20260401"}],
    betas=["managed-agents-2026-04-01"],
)
print(agent.model.inference_geo)
```

Your workspace's `allowed_inference_geos` policy must include the value, unless that policy is `"unrestricted"`. Otherwise the save returns a 400.